Ingrid, a data analyst, has a Claude Code mod that logs tool activity, but the note shows up before the tool has done anything. She wants it to appear once the tool is finished, without disturbing what Claude gets back.

Her hook, the function that Claude Code runs on the `tool.call` event, needs to wait for the rest of the chain. The `next(e)` call runs the next handler and resolves to the result, so the hook awaits it, does its own work, and returns that result:

```javascript
on('tool.call', async ($, e, next) => {
  const result = await next(e)
  $.ui.log(e.tool + ' finished')
  return result
})
```

The log line now follows each completed tool. Because the hook hands back exactly what `next(e)` resolved to, Claude reads the same result that it would have read without the hook.